**Message threads: five beliefs to correct before writing recovery code**

These corrections apply to applications that send `thread` themselves on the Claude Messages API (beta `message-threads-2026-08-12`), where a continue request sends only new messages and a replay re-sends the stored conversation in a new thread.

*"Only a missing thread calls for a replay."* Three codes on a continue request do: `thread_not_found`, `thread_already_continued` and `thread_continue_in_flight`.

*"`thread_not_found` always means replay."* If the reply just before it was itself produced by a replay, stop using threads for that conversation instead.

*"After giving up on a thread, try one again next turn."* The recommended Python pattern sets `threaded = False` once and never sets it back. It does so on `thread_unsupported_request`, from either a create or a continue request, and on `thread_not_found` for the continue that comes right after a replay. The failed turn is sent again straight away without `thread`, as is each turn that follows.

*"The unthreaded request needs special setup."* It is the ordinary full-conversation call, with `thread` and `betas` both absent:

```python
client.beta.messages.create(
    model="claude-opus-5-6", max_tokens=16000, cache_control={"type": "ephemeral"},
    system=SYSTEM,
    messages=history + new_messages,
)
```

`SYSTEM` holds the system prompt, `history` the application's copy of earlier turns and `new_messages` the current input. The cost of this path is that the whole conversation is uploaded on every turn.

*"A refusal is handled by sending the same input again."* When a reply has `stop_reason == "refusal"`, do not continue that thread, and on the next turn leave out or rephrase the refused messages. The exception concerns tools: a `tool_use` from Claude that is still unanswered needs its `tool_result` regardless.